A deployment assistant spends most of its output on tool calls that write configuration files. Its developer has drafted a special branch that aborts the job whenever Claude declines partway through producing a tool call, assuming that no backup model could step in at that point.

The assumption is wrong for a request that uses server-side fallback, configured with `fallbacks`, and also enables Resumable Messages (beta, header `resumption-2026-10-08`). With both in place, a refusal inside a tool call can fall back to another model.

The assistant still has cleanup to do. Complete blocks from the model that refused remain in `content`, while an incomplete block does not and should be removed from the display. The API skips each tool call with no result that precedes a `fallback` block in the same `assistant` message, and the assistant must not run a skipped call.